Claude Managed Agents on Amazon Bedrock has its own three resources in the Anthropic Terraform provider, and their data sources are usable too:

* `anthropic_beta_bedrock_agent`
* `anthropic_beta_bedrock_memory_store`
* `anthropic_beta_bedrock_memory`

As `beta_` types, all three call a beta API. The provider block's `workspace_id` argument also means something specific on this platform: its value names an Amazon Bedrock project.